Step 7 of the Claude Security plugin's configuration interaction audit is adversarial validation by a clean agent, one that is never given the auditor's trace or notes. Every finding in both classes, implicit disabling combinations and inconsistent combinations, goes to it. For a finding, the clean agent receives the exact option names and values, the claimed joint effect and the affected enforcement point. Only confirmed findings enter the report and the counts; refuted and unresolved items are recorded separately. Byproducts flagged to the user, such as an undocumented single-option disable or a likely vulnerability, go to a clean agent too.